**Q: After I refactored my saved Claude Code workflow to build the description from a constant, its command vanished from the slash menu. Why?**

The variable in `meta` is the cause. In a saved dynamic workflow script, `export const meta` has to be the first statement in the file, and it has to be a plain object literal that includes a `name` and a `description`. When it contains anything other than literal values, such as a variable, a function call, or a spread, Claude Code drops `/<name>` from `/` autocomplete. Write the values inline:

```javascript
export const meta = {
  name: 'audit-routes',
  description: 'Audit every route handler for missing auth checks',
}
```

Move your constant below this block, then run `/reload-skills` so the current session re-reads the workflow directories.